Two hours into refactoring a billing module, Tomasz runs `/model` in Claude Code to get a second opinion from a different model. He has changed nothing else, yet the next reply takes much longer than usual, and he suspects a network problem.

His network is probably fine. Claude Code relies on prompt caching, in which the API reuses the part of a request that it recently processed. Each model has its own cache. After a switch with `/model`, the next request reads the entire conversation history with no cache hits, even though the content is identical.

That slower, more expensive turn happens once, and then the conversation is cached for the new model. Tomasz can avoid the cost next time by picking his model at the top of the session instead of switching mid-task.